**Q: No more roots in MCP? How does my server find out which folder to work on?**

Roots were deprecated as of Model Context Protocol (MCP) version `2026-07-28` and are scheduled for removal. New implementations should pass directories or files to the server through one of three routes:

- **Tool parameters**, where the directory or file is an argument of the tool call.
- **Resource URIs**, where a URI identifies the directory or file.
- **Server configuration**, where the location is part of how the server is set up.

Tool parameters suit input that the model can take from the conversation. If a user names a project folder in chat, the model can supply it as a tool argument.